**When a mirrored model catalog is not picked up**

Several mistakes keep Claude Desktop on 3P (third-party) from loading a mirrored copy of Anthropic's model catalog. A mirror address that redirects fails, since redirects are not followed. A file that someone modified or signed again is rejected, leaving the last good catalog in use. A configured value that is invalid disables catalog fetching entirely, with no return to `downloads.claude.ai`. The address should begin with `https://`. All of these checks concern `modelCatalogUrl`, a key supported since version 2.110.0 and unavailable in the Admin Console.